A support lead, Halima, finds an odd formatting preference in her helpdesk agent's memory on Amazon Bedrock. She wants to trace which run of the agent wrote it, and has been comparing timestamps across logs to guess.

Memory versions in the beta memory store API of Claude on Amazon Bedrock record who made each change. A memory version is one entry in a memory's history, and its `created_by` object names the author. In the example response of the Redact a Memory Version endpoint, it looks like this:

```json
"created_by": {
  "session_id": "sesn_011CZkZAtmR3yMPDzynEDxu7",
  "session_thread_id": "sthr_011CZkZVWa6oJjw1rgXZpnBt",
  "tool_use_id": "sevt_011CZkZHLu7fYzm1hXNPeRjv",
  "type": "session_actor"
}
```

Here `type` is `"session_actor"`, and three IDs identify the origin: `session_id` with the `sesn_` prefix, `session_thread_id` with `sthr_`, and `tool_use_id` with `sevt_`. When a version carries this shape, Halima can read the session, thread, and tool use directly from it.